`quickstart-agent.md` defines the first agent you create on self-hosted Claude Managed Agents. Its frontmatter sets the name, the model `claude-opus-5-6` and one tools entry, and a line of text follows:

```markdown
---
name: Quickstart agent
model: claude-opus-5-6
tools:
  - type: agent_toolset_20260401
---

You are a helpful assistant.
```

With this file, the agent has the built-in tools and may run them without asking you first. Save it, then create the agent from a terminal where the `ant` CLI points at your server:

```bash
ant apply --yes quickstart-agent.md
```